Repeated failures to fetch a federation issuer's JSON Web Key Set can lead Anthropic's JWKS poller to pause polling for that issuer. A configuration using the Anthropic Terraform provider can detect the pause by reading the issuer with the `anthropic_federation_issuer` data source, where the condition is marked by a set `jwks_polling_disabled_at` attribute.

```hcl
output "jwks_poll_paused_since" {
  value = data.anthropic_federation_issuer.idp.jwks_polling_disabled_at
}
```